**`webhook-id` equals the body's `request_id`**

`webhook-id` is the header that uniquely identifies one Inference hooks delivery, and its value is the same as `request_id` in the request body. An AI security server, the HTTPS service a Claude Enterprise organization runs to return verdicts, can use it as an idempotency key. Anthropic sends the header name in lowercase, but a proxy may change its case, so the lookup must be case-insensitive. In Python:

```python
lowercased = {name.lower(): value for name, value in headers.items()}
message_id = lowercased["webhook-id"]
```